`allowCrossMarketplaceDependenciesOn`, the allowlist in the root marketplace's `marketplace.json`, produces one of two failures in Claude Code when it omits the marketplace of a dependency that isn't already enabled. For a dependency declared in the marketplace entry, `claude plugin install` refuses the install, names the field to set, and prints a message containing:

```text
Dependency "audit-logger@your-shared-marketplace" (required by deploy-kit@your-marketplace) is in marketplace "your-shared-marketplace", which is not in the allowlist
```

For a dependency declared in `plugin.json`, the install completes without the dependency, and the plugin then fails to load.